Some users may prefer to read metrics results from Model Context Protocol (MCP) servers without a chart beneath them. Claude Code places charts under those results through its built-in easel mod, as Anthropic's November 20, 2026 changelog entry explains, and it lets users switch them off. The place to make that change in Claude Code is `/config`.